Because continuous integration is changing so fast, Sachin Malhotra argues, a critical service should not run as one instance, with one exception: when the team is able to measure both the service and any canary changes. For the same reason he advises holding state outside the process from the very beginning. Both recommendations date from September 14, 2026 and come out of his experience with Anthropic's test impact analysis service, whose single-process v0 design could not be sharded horizontally.